**I'm seeing empty text segments in my transcript when Claude uses web search. Bug? I'd also like to show "Searched for…" inline at the right spot.**

Those segments are intentional, and they are what you need. In the Claude for Foundation Models Swift package (beta), each call to a server tool (one that runs on Anthropic's infrastructure) appears as an empty text segment in a `Transcript.Response` entry. Pass each segment to the entry's `claudeServerToolActivity(for:)` method. You get a `ClaudeServerToolActivity` for a server tool call and `nil` for anything else.

```swift
for case .response(let entry) in session.transcript {
  for segment in entry.segments {
    if let activity = entry.claudeServerToolActivity(for: segment) {
      if case .webSearch(let search) = activity.content { print("Searched for \(search.query)") }
    } else if case .text(let text) = segment {
      print(text.content)
    }
  }
}
```